Mathematical precision and reproducibility, in addition to sound reasoning, were the qualities Anthropic claimed in October 2024 for answers backed by executed code. Writing code was something Claude had always been able to do, Anthropic said; running that code inside Claude.ai was the new part. The feature that added this step, building on Claude 3.5 Sonnet, was the analysis tool, which ran JavaScript.